Get Activity Summaries is an analytics endpoint in the Claude API, called with `GET /v1/organizations/analytics/summaries`. It reports how an entire organization used Claude over a range of dates, including counts of active users, assigned seats, pending invitations and adoption rates. Two conditions govern access: the organization must be on a Claude Enterprise plan, and the API key that makes the request must have the `read:analytics` scope.

```
GET /v1/organizations/analytics/summaries?starting_date=2026-01-15
```